Before committing next quarter's engineering time, Hugo, a platform architect, wants to know which changes to Model Context Protocol (MCP) connection handling are being worked on right now. He would hate to build something that duplicates an effort already under way.

Connection management and lifecycle are in scope for the MCP Transports Working Group, which evolves MCP transport bindings. Its active work items are found in two places in the `modelcontextprotocol/transports-wg` GitHub repository. One is the list of open pull requests, at https://github.com/modelcontextprotocol/transports-wg/pulls. The other is the `roadmaps/` directory, at https://github.com/modelcontextprotocol/transports-wg/tree/main/roadmaps. Hugo goes through both and compares what he finds with his team's plan before scheduling any work.